**Why some contacts never show up in a Common Room preview**

A person missing from an audience preview, and impossible to enroll, place on a call list or export, may have opted out. Opting out removes a contact from all audiences, so the contact is absent from both the preview and the action that follows. The Common Room plugin's contact-actions skill states this rule alongside its steps for cleaning an audience.